Hana organizes a developer meetup and wants to put on the Minecraft diamond-mining contest from Anthropic's Code with Claude workshops. She will be running the room, not competing, so she needs instructions for organizers and a backup way to stand up the shared server.

Two files in the `agent-battle/` directory of the `anthropics/cwc-workshops` repository are meant for her role, which Agent Battle calls the facilitator. `HOST.md` is the facilitator runbook, and the Agent Battle README sends anyone hosting a session there instead of through the participant steps. `host.sh` is the facilitator's script for a self-hosted event server, and it is labeled the fallback path. The event server is the shared piece that carries the leaderboard, the wiki MCP, the bot relay and the admin panel.

Hana starts with `HOST.md` and keeps `host.sh` as her fallback. Her attendees use a different launcher, `setup.sh`.